**The volume shows free space, but Claude Code still reports a disk problem**

Free space on the volume holding Claude Code's temporary directory doesn't always settle the matter. In some cases you have to delete files that belong to you on that volume regardless of the space it displays; those cases are marked `Disk quota used up:`, `disk quota is used up (EDQUOT)`, or `Disk full: a test write`. In others, clearing unneeded files anywhere on the volume works, and those read `Disk full: this computer's volume` or `disk is full (ENOSPC)`. Once room exists, ask Claude to rerun the command.